**Q: I set `CLAUDE_CODE_OVERLOADED_RETRY_MAX_DELAY_MS=10000` to shorten waits after overload errors in Claude Code. Why did nothing change?**

That value is out of range. The variable accepts only whole milliseconds from 32000 to 300000 in plain digits, and Claude Code treats anything else as unset. It sets the ceiling on the backoff between retries of a request that the API rejects with a `529` overloaded error. The default, 32000, is also the lowest allowed value, so you can only raise the ceiling, which lets later retries keep spreading apart.

```bash
export CLAUDE_CODE_OVERLOADED_RETRY_MAX_DELAY_MS="64000"
claude
```

The variable requires Claude Code v2.1.296 or later, values above 64000 require v2.1.323 or later, and there are situations in which it has no effect.